The code execution tool on the Claude Platform moved to v2, in beta, on September 2, 2025. The original tool was Python-only, and v2 replaced it. The new version offered Bash command execution and direct file manipulation, and those capabilities included writing code in languages other than Python. A task that called for shell commands was therefore within reach of v2.